Less need for extensive editing and revisions, steady brand consistency, and creative angles that humans may overlook were benefits that Anthropic attributed to Claude in marketing work. The reduced editing was credited to the high-quality, creative content Claude produced. These claims appeared in Anthropic's case study of Copy.ai, a go-to-market AI platform that had adopted the Claude 3 model family.